A team that wants to review or audit the instructions an AI coding agent follows can use the tools it already has for code. Git history logs how the instructions changed, and code owners approve edits during pull request review. With Claude Code this works because the team's conventions are applied through a version-controlled file that Claude reads every session, named CLAUDE.md.